**Accepted at night, failed by morning**

To refresh its catalog, a furniture retailer queues thousands of product description requests overnight. Some were copied from a live assistant in which slow image rendering jobs report back later. No rejection appeared for them, yet each of those items came back failed.

The overnight queue is batch processing on Claude Platform, and the copied requests use async tools, which batch processing doesn't support. The failure also looks different there. In a batch, a request that has the wait tool (the tool named `wait` that async tools use) or a `tool_result` block's `status` field ends with an `errored` result instead of a 400 error. A monitor that watches only for 400s misses it. The developer should filter out requests with either element and send them to the Messages API outside a batch.